One client insists on a term that differs from the firm's usual position, and the lawyer handling it doesn't want that exception applied to anyone else. Anthropic's claude-for-legal product-legal plugin has a place for this. In the matter-workspace skill's `matter.md` template, the summary file for each engagement, "Matter-specific overrides" holds "Any deviation from the practice-level playbook that applies to this matter and only this matter." The template illustrates it with three examples:

```markdown
- [e.g., "LoL cap: client requires 24 months, not house standard 12."]
- [e.g., "Tone: relationship-preserving — counterparty is a strategic partner."]
- [e.g., "Governing law: must be English law, not Delaware."]
```

These cover a client-required liability cap, a tone suited to a strategic-partner counterparty, and a required governing law. The numbers and jurisdictions are illustrations. The lawyer states his own exception during the intake interview that `/product-legal:matter-workspace new <slug>` runs.